**Custom tools in Claude Managed Agents**

A custom tool in Claude Managed Agents is a tool that your own application executes; Anthropic does not run it. When the agent calls one, the session emits an `agent.custom_tool_use` event carrying the tool's inputs. Your client runs the tool, provided the call is permitted, and returns the output in a `user.custom_tool_result` event. The session continues once every blocking call is resolved. With async tools, the session can stay `running` while a call is still outstanding.